**How to write the Claude Docs for a differentiated lesson**

These steps follow the `claude-artifact.md` rendering file of the `k12-lesson-differentiation` skill in anthropics/k12-teacher-skills. The file `differentiation.json` holds the lesson's content. Each document in it becomes either a Claude Doc (used when exact format doesn't matter to the reader, such as a plan an adult reads) or Design pages (fixed printable pages on a Design canvas).

1. Make one Doc for each document that became a Doc, starting with the teacher plan. Title it with the lesson and the document's name.
2. Put everything from that document in `differentiation.json` into the Doc, in the same order.
3. Insert each `number_line` as a picture, the way Claude Docs' own instructions say.
4. Set each `callout` apart from the script around it. A `callout` is something the teacher has to find at a glance in the middle of a lesson, so it gets a block of its own, either a quote block or a one-cell table, with its label in bold on the first line.
5. Read the first Doc back before writing the rest.
6. If a Doc can't be created, make that document Design pages instead, and don't mention Docs to the teacher.

The plan also has to account for the worksheets. Everything a worksheet uses should be named in the plan, and any number line the plan talks about must be there to see, in the Doc or on the canvas page called "Teacher figures". Decoration aside, nothing students read or use belongs on a page unless it is in `differentiation.json`. Anything Claude added while designing goes into that file and the plan first.